**How to pull a complete, traceable data set from Infor M3**

These steps follow the rules that the Claude for Manufacturing plugin gives its skills in `shared/erp-connectors.md` for reading from the Infor M3 ERP system.

1. **Filter the call.** Every M3 pull is limited to the facility and warehouses in the plant profile's `### ERP scope` and to the date window.

2. **Read the error text before judging the call.** When a list call answers "Record does not exist", M3 is saying that it found none. Report that result as empty. It is neither a failed check nor a zero, a distinction that the plugin covers in `absent-is-not-zero.md`. Every other error is a failed check, and the report names the call that failed.

3. **Count the rows.** M3 searches stop at about 30 rows and give no warning. At 30 rows or more, assume that further rows exist. Tighten the filter by date, item or status and pull again until a page comes back with fewer.

4. **Declare the slicing.** The data quality report must say whenever a data source was pulled in slices.

5. **Parse both date formats.** Expect `YYYYMMDD` (`20261015`) as well as `YYYY-MM-DD` (`2026-10-15`), sometimes within one record. A shipment has one of each. Read a time such as `1600` as 16:00.

6. **Tag each row with its origin.** M3 rows take `infor_m3` as their `source_system` value, and references follow the pattern `infor_m3:<record>/<id>`:

```
infor_m3:mo/4001015937
infor_m3:delivery/4111327
```

The first reference points to a manufacturing order (MO) and the second to a delivery.